**Q: I keep seeing `paused_reason.error.error` in the Anthropic Terraform provider's deployment schema. Is the doubled "error" a typo?**

A: It isn't a typo. In the `anthropic_beta_deployment` data source, `paused_reason` explains why a Claude Managed Agents deployment is paused, and it has two variants, `error` and `manual`. The `error` variant contains a nested attribute that is also called `error`, and this inner attribute holds the failed run's error. That nesting produces the path `paused_reason.error.error`. The other variant is simpler: `paused_reason.manual` lists no attributes of its own in the schema, so it has nothing nested beneath it.